# Decision guide: which event source to read in a multiagent session

Claude Managed Agents (beta, header `managed-agents-2026-04-01`) gives each agent in a multiagent session its own session thread. You can read the session-level stream, known as the primary thread, or a single thread's stream or event list.

**You want an overview.** Read `/v1/sessions/{session_id}/events/stream`. Critical events from other threads are proxied to it.

**You are following a workflow run**, a server-run program written by the primary thread's agent. The primary stream again fits. It receives `workflow_run.*` events, each run thread's `session.thread_created` (with `workflow_run_id`) and its running, idle and terminated statuses, plus cross-posted tool calls that wait on your client. The exception is a run thread's prompt, which stays on that thread's stream.

**You are investigating one agent's reasoning and tool calls.** Go to its thread: `/v1/sessions/{session_id}/threads/{thread_id}/stream`.

**You want a subagent's text as it is generated.** Use that thread stream with `event_deltas[]`, the same preview parameter that the session-level stream takes. The session-level stream cannot serve here, because each connection previews only the thread it is reading.

**You need what already happened.** List the events for a complete history. In Python:

```python
for event in client.beta.sessions.threads.events.list(
    thread.id,
    session_id=session.id,
):
    print(f"[{event.type}] {event.processed_at}")
```

**Whichever you choose, read message names from that thread's viewpoint.** `agent.thread_message_sent` means the thread you are reading sent a message, and `agent.thread_message_received` means one arrived from another thread. A task that the primary thread's agent delegates shows as received on the child's stream.